**When two citations appear to share a boundary number**

Take the plain text "The grass is green. The sky is blue." Claude can cite its first sentence as characters 0 to 20 and its second as 20 to 36, which looks like an overlap but is not one. Similarly, a PDF reference reading 5 to 6 covers page 5 and leaves page 6 out. In the Claude API, the closing value of a citation range is never part of it: `end_char_index` in `char_location` and `end_page_number` in `page_location` are exclusive.